Claude's browser use tool is the closer fit than the computer use tool when a task stays inside the browser. With it, Claude navigates to webpages, reads them and interacts with them, and all of this happens in a browser environment that the developer runs. The computer use tool addresses a wider target: it provides screenshots plus mouse and keyboard control of a desktop environment. The deciding question between the two Claude Platform tools is whether the work remains within webpages.